Priya builds an internal assistant for a software team, and she wants it to use GitHub tools that someone has already packaged in a Model Context Protocol (MCP) server. She has the server, but she can't see where her own application is supposed to plug in.

The piece she needs is an MCP client. It lives inside her application server and acts as the communication bridge between that server and MCP servers. Every tool that an MCP server provides is reached through the client, which makes it her access point. When Priya's code wants the list of GitHub tools, it asks the MCP client. When it wants one of those tools run, it asks the MCP client again. The client exchanges the messages with the GitHub MCP server and hands the results back to her application.